Grouping Claude Code and Cowork sessions by cost code is possible from any of the three local session endpoints in the Claude Compliance API. Two conditions decide whether a user can apply such a label to a session on their machine: the Claude Enterprise organization has to be eligible for the feature, and the session must not be in a claude.ai project. A value like `{"cost_code": "CC-4410"}` then comes back in the format already used for chats, under the field named `tags`.